Drafts and demos, not additional standing groups, are the intended output when MCP authorization topics are worked through. Anyone following the conversation has only a single channel and a single recurring call to watch, since both debate and rough consensus are confined to them. This is how the Model Context Protocol's Authorization Interest Group operates, and its Discord channel is named `#auth-ig`.